Anyone who wants Google-side records of Claude's test request has to prepare in advance, because the relevant logging is disabled until someone enables it. For a Google Cloud identity connection in Claude Tag, the services to cover are the Security Token Service API, Cloud Storage, and, only if Claude acts as a service account, the IAM Service Account Credentials API. The setting to switch on for each of them, before asking Claude to run the connectivity check, is Data Access audit logs.